Maintaining quality while moving faster is something an organization is better positioned to do once it works out how to scale human oversight without creating bottlenecks, in Anthropic's view. Anthropic ties this point to a widening gap between early adopters of agentic coding and late movers. Both claims appear in the foreword of its 2026 Agentic Coding Trends Report.